Keyword rules have run the IT help desk at a university for years. A message containing "password" goes to accounts, and a message containing "projector" goes to classroom support. The rules say nothing about how pressing a problem is or who has the skills to fix it.

Ticket routing with Claude is a classification task. Claude analyzes the content of a support ticket and places it in predefined categories, which can be based on issue type, urgency, required expertise, or other relevant factors.

The developer's first step is to define those categories. The help desk might sort by issue type (accounts, network, classroom equipment) or by urgency. The prompt sent through the Claude API then contains the ticket text and lists the valid labels. Claude Haiku 5.5 (`claude-haiku-5-5`) at `low` effort handles simple, high-volume classification like this.